Tomás runs Claude Code in a terminal against Amazon Bedrock with the `sonnet` alias. One morning the checklist that tracked multi-step work had vanished, and the session began in a permission mode he had never chosen.

Both came with Claude Code 2.1.354 on December 21, 2026. The aliases `sonnet` and `opusplan` changed to Sonnet 5.6 in most Bedrock regions (from 4.5) and on Claude Platform on AWS (from 4.6), and that move turns the to-do list off. An environment variable keeps it:

```bash
export CLAUDE_CODE_ENABLE_TODO_TOOLS=1
```

The second change applied to terminal and VS Code sessions moved to Sonnet 5.6 on Amazon Bedrock: they were changed to start in auto mode if no mode is set. Tomás stops that by setting `disableAutoMode` to `"disable"`.